A partner at a mid-sized accounting practice wants to know which parts of a large firm's business get rebuilt around AI first, so she can decide where her own team should look. One data point comes from KPMG. In an interview that Anthropic published on November 23, 2026, Todd Lohr, KPMG US Vice Chair and Head of Client Technology & Innovation, was asked what KPMG was building with Claude next. He answered: "We've already started to put Claude to work to build AI-native ways of working in our business, specifically in tax and private equity."

Lohr named two areas, tax and private equity, and described the work as already begun by that date. Earlier in the same interview he said KPMG's tax business runs on a platform called Digital Gateway, and that with Claude integrated the firm had introduced Digital Gateway Powered by Claude.